**Guardrails for fragile operations in a skill**

Operations that are fragile and error-prone, work where consistency is critical, and steps that must run in a specific sequence all call for the same treatment when a skill is written for Claude: specific scripts with few parameters. Anthropic's skill-creator guide in the financial-services repository compares such a task to a narrow bridge with cliffs that needs guardrails, and its term for this level of specificity is low freedom.